**Do tool arguments arrive typed? It depends on the SDK**

Fields with declared types are what tool code receives in two of these Claude SDKs under the beta tool runner, the helper that runs tools on Claude's request. Go hands the handler its input struct, so a sum is written `input.A+input.B`. Java hands the function an instance of the input class, already parsed. The C# pattern Anthropic shows works differently: the `Run` delegate indexes into `toolUse.Input` with the parameter name and then calls a getter, as in `toolUse.Input["a"].GetDouble()`.